**Every `comment` in my Compliance API Security posture pull is `null`. Did our admins really never leave a note when they attested?**

You can't tell until you check the top-level `comments_status` field, which says whether attestation comments were read. `comment` is `null` in two situations: no comment was saved, or `comments_status` is anything other than `available`. A response with `"comments_status": "not_enabled"`, for instance, has a `null` comment on every attestation. When a comment does come through, it holds at most 2,000 characters.

The same `attestation` object gives the time that the attestation was made in `attested_at`, an RFC 3339 string in UTC. Times have either no fractional digits or six, so parse them before comparing.